Most days, the developer of a warehouse shift-notes summarizer manages resources with commands such as `ant beta:agents list`, using `ant`, the Claude Platform command-line tool. Today he wants to send a raw HTTP request and assumes that his sign-in works only inside `ant`.

The credentials from `ant auth login` reach further than that. They also authenticate direct HTTP requests to the Claude API from `curl` or another HTTP client, with the access token sent as a bearer token in `Authorization`:

```bash
curl https://api.anthropic.com/v1/messages \
  -H "Authorization: Bearer $(ant auth print-credentials --access-token)" \
  -H "anthropic-version: 2026-10-21" \
  -H "content-type: application/json" \
  -d '{
    "model": "claude-opus-5-6",
    "max_tokens": 256,
    "messages": [{"role": "user", "content": "hi"}]
  }'
```

The `x-api-key` header is left out because it is only for API keys. One setting calls for a different method: CI jobs should use Workload Identity Federation.